**`claude-haiku-4-5@20251001`: why the at sign, and where is it used?**

That's how Claude Models on Google Cloud (Google managed) writes IDs for Claude models from before the 4.6 generation. The `@` separates the snapshot date from the rest:

```text
claude-{name}-{major}-{minor}@{YYYYMMDD}
```

The other Google Cloud offering, Claude Models on Google Cloud (Anthropic managed), follows the Claude API format and uses a hyphen in that position, as in `claude-haiku-4-5-20251001` for Claude Haiku 4.5. Check which of the two offerings your project uses before choosing the separator. Models from the 4.6 generation onward have no date in the ID, so both offerings match the Claude API for them.